An endpoint security tool that looks for text in process command lines can overlook a match when the text is broken across two arguments. On Windows, Claude Code can produce that situation when it divides a long Bash command into several arguments before handing it to Git Bash. An organization that relies on this kind of matching can prevent the division with the managed setting `disableWindowsBashCommandSplit`, set to `true` in the settings it deploys. Claude Code v2.1.319 or later is needed, and the trade-off is that the unsplit command may be cut short.

```json managed-settings.json
{
  "disableWindowsBashCommandSplit": true
}
```